**Letting CI decide when members receive a plugin build**

Shipping a plugin on every Git tag, yet releasing it only after checks pass, is possible when three things are in place. The organization owns the plugin. Its marketplace is `manual`, because uploads into a Git-synchronized marketplace are not accepted. The Enterprise Admin API key that CI uses carries the scopes `read:plugins` and `write:plugins`. With those conditions met, a Claude Enterprise organization can run the release-pipeline workflow of the Plugins API, where CI both publishes builds and chooses which one is served.